**Worked example: narrowing Claude API access from GKE with a CEL condition**

*Goal.* A pod on Google Kubernetes Engine (GKE) with Workload Identity should reach the Claude API as `inference-worker@my-project.iam.gserviceaccount.com`, and only from the project `my-project`.

*Background.* Workload Identity Federation (WIF) swaps the pod's Google-signed identity token for a short-lived Claude API access token, once the Google issuer is registered with Anthropic and the Google service account is bound to an Anthropic service account. A federation rule states which token claims must match.

*Step 1: request a full token.* The pod asks the metadata server for the audience registered with Anthropic:

```text
GET http://metadata.google.internal/computeMetadata/v1/instance/service-accounts/default/identity?audience=https://api.anthropic.com&format=full
Metadata-Flavor: Google
```

The `format=full` parameter brings in `email`. On GKE, such a token also holds `google.compute_engine.project_id`, `google.compute_engine.zone` and `google.compute_engine.instance_name`.

*Step 2: pin the identity.* The rule matches on two claims, `sub` (the service account's opaque numeric unique ID) and `email` (its readable address):

```json
"match": {
  "audience": "https://api.anthropic.com",
  "claims": {
    "sub": "104892101234567890123",
    "email": "inference-worker@my-project.iam.gserviceaccount.com"
  }
}
```

*Step 3: add the location test.* The rule's `condition` matcher takes a Common Expression Language (CEL) expression:

```text
claims.google.compute_engine.project_id == "my-project"
```

The zone and instance name claims can be referenced in a `condition` as well, which is how access is scoped to a particular cluster or node pool.